An access token from `gcloud auth application-default print-access-token` can authenticate a request for a Claude Managed Agents memory store, the workspace-scoped container for agent memories. The URL names the project, the `global` location and the workspace, then continues with `/invoke/v1/memory_stores/` and the store's ID.

```bash
curl https://claude.googleapis.com/v1/projects/$ANTHROPIC_GOOGLE_CLOUD_PROJECT/locations/global/workspaces/$ANTHROPIC_GOOGLE_CLOUD_WORKSPACE_ID/invoke/v1/memory_stores/$MEMORY_STORE_ID \
    -H 'anthropic-version: 2026-10-21' \
    -H 'anthropic-beta: agent-memory-2026-07-22' \
    -H "Authorization: Bearer $(gcloud auth application-default print-access-token)"
```

Written this way, the command is the beta Retrieve a Memory Store request for Google Cloud (Anthropic managed).